QuickBooks supplies accounts receivable aging, accounts payable (AP), recurring costs and the balance sheet to the cash-flow-snapshot skill in Anthropic's small-business plugin. AP takes two calls. The balance sheet's A/P line gives the total, and `qbo_accounting_get_ap_aging_detail`, with `due_before` set to the forecast horizon, gives the timing of what leaves, with rows bucketed by due date and credits kept apart. The skill never relies on the AP aging summary, because it nets vendor credits and goes negative. It also warns that an unconstrained detail call overflows.